**Q: I passed `--no-color` to `ant` and still got colored output. I thought command-line flags always beat environment variables?**

Check whether `FORCE_COLOR` is set in your environment. In the `ant` CLI for the Claude API, `--color` turns colored output on and `--no-color` turns it off, but neither flag overrides `FORCE_COLOR`. They do override the `NO_COLOR` variable, so `--color` works even in a shell where `NO_COLOR` is set.

With no flags involved, the default depends on the destination: standard output is colored only when it's going to a terminal. Output sent through a pipe or to a file is uncolored by default. To make `--no-color` take effect in your case, unset `FORCE_COLOR` before running the command.